General-purpose assistants let end customers ask anything and deliver Claude's answers as written. On Claude Platform, which labels an offering promptable or non-promptable based on what its end customers can do, this type of product is promptable. The classification also covers an assistant built for one profession: if its users can still ask anything and read Claude's answers as written, the professional focus leaves the product in the promptable class.